**Keep-tail and background compaction under preserved thinking**

Keep-tail and background compaction are client-side schemes for shortening a Claude API conversation. Neither has an append-only form without the `compact-2026-09-04` beta (on-demand compaction), but a rewrite is not required. Measure the scheme the product already has, choose `"error"` or `"drop_block"` for `prefix_mismatch_behavior`, and record the decision. When your own code summarizes or cuts older turns, either remove the `thinking` blocks from the kept turns or send `"drop_block"`; a planned drop after your own summary is a legitimate use of that value.